**"Not medically necessary" as a vague denial reason**

The phrase "not medically necessary" is singled out as too vague to serve as the reason for denying a prior authorization request. What Claude is told to write instead is the exact coverage criteria that the request failed to meet, together with references to the policy. This demand for specific denial reasons is part of the guidance for Claude in the Decision & Notification subskill, which belongs to the Prior Authorization Review skill for health insurance payers that Anthropic publishes in its anthropics/healthcare GitHub repository.